`AnthropicOkHttpClient.fromEnv()` is the factory call that creates a Claude API client in the Anthropic Java SDK. The class is imported from `com.anthropic.client.okhttp.AnthropicOkHttpClient`. The types used for a Messages API request and its reply, namely `Message`, `MessageCreateParams` and `Model`, sit in a separate package, `com.anthropic.models.messages`. A first program therefore draws its imports from two places.

```java
import com.anthropic.client.okhttp.AnthropicOkHttpClient;
import com.anthropic.models.messages.Message;
import com.anthropic.models.messages.MessageCreateParams;
import com.anthropic.models.messages.Model;

static void main() {
    var client = AnthropicOkHttpClient.fromEnv();
}
```